# One Create Workspace call, three platforms

The Create Workspace operation is available on the Claude API, on Claude Platform on AWS and on Google Cloud (Anthropic managed). In all three cases the request is a POST with a JSON body, the URL ends in `/v1/organizations/workspaces`, and the headers include `Content-Type: application/json` and `anthropic-version: 2026-10-21`. The host and the authentication differ.

On the **Claude API**, the host is `api.anthropic.com` and the API key is a bearer token:

```bash
curl https://api.anthropic.com/v1/organizations/workspaces \
    -H 'Content-Type: application/json' \
    -H 'anthropic-version: 2026-10-21' \
    -H "Authorization: Bearer $ANTHROPIC_API_KEY" \
    -d '{"name": "Workspace Name", "display_color": "#6C5BB9", "external_key_id": "ekey_01SDCCSbTxrXDpWc1phhtcfK", "tags": {"env": "prod", "team": "platform"}, "user_profile_id": "uprof_01SDCCSbTxrXDpWc1phhtcfK"}'
```

On **Claude Platform on AWS**, the host contains the Region: `https://aws-external-anthropic.$AWS_REGION.api.aws/v1/organizations/workspaces`. In place of a bearer token, curl signs the request, and two more headers are sent, one with the session token and one with a Workspace ID:

```bash
    --aws-sigv4 "aws:amz:$AWS_REGION:aws-external-anthropic" \
    --user "$AWS_ACCESS_KEY_ID:$AWS_SECRET_ACCESS_KEY" \
    -H "x-amz-security-token: $AWS_SESSION_TOKEN" \
    -H "anthropic-workspace-id: $ANTHROPIC_AWS_WORKSPACE_ID" \
```

The body needs one point of care on AWS: when `external_key_id` refers to an AWS KMS key, its value is the key's ARN.

On **Google Cloud (Anthropic managed)**, the URL includes the Google Cloud project and the `global` location before the usual path: `https://claude.googleapis.com/v1/projects/$ANTHROPIC_GOOGLE_CLOUD_PROJECT/locations/global/claudeOrganization/invoke/v1/organizations/workspaces`. Authentication is again a bearer token, but the token comes from the `gcloud` tool rather than from an Anthropic API key:

```bash
    -H "Authorization: Bearer $(gcloud auth application-default print-access-token)" \
```

A script that moves from one platform to another therefore changes its URL and its authentication lines, while the path suffix, the content type and the version header stay as they are.